**Four paths from a Bundle to a channel**

In Claude Tag, a Bundle gives Claude access. It holds items including instructions, repositories, plugins, credentials, and domains. Read-only mode, part of the beta Claude Tag API for Claude Enterprise organizations, restricts manual changes in claude.ai and Slack, but it doesn't fully lock that access. The reason is clearer when the paths by which a Bundle affects a channel are taken one at a time.

*Contents.* An organization owner or a Claude Tag admin can create a Bundle or change what it holds in claude.ai, and some other people can make limited changes. People who can edit a channel can also change the contents of that channel's own Bundle. An added repository or credential can alter what Claude can use even though no attachment moved.

*Direct attachment.* The lock is strongest here. For an ordinary Bundle, attaching or detaching on a channel, group direct message, or workspace is refused, and so is deleting the Bundle while it's attached to one of those. Attachments anywhere else, the Slack defaults (Claude Tag's **Slack** page in claude.ai) being one example, can still be added and removed.

*Exempt Bundles.* The attachment rules skip two kinds: the on-call Bundle and a channel's own Bundle. People may attach, detach, and delete these wherever they're attached. An ordinary Bundle can't be relabeled to gain the exemption, because turning a Bundle into the on-call Bundle is refused. Turning the on-call Bundle back into a normal one is refused as well.

*Channel rules.* A channel rule applies a Bundle in many channels at once. Read-only mode doesn't cover these rules at all, so a person who sets one can give Claude a Bundle's access in a channel even though attaching that Bundle to the channel directly would be refused.